**Q: My `client.Messages.New` call succeeded in Go, but I expected the reply to be one string. How do I print what Claude said?**

The reply arrives in `response.Content` as a list of content blocks, each with its own type. In the Anthropic Go SDK, you loop over those blocks, call `AsAny()` on each, and use a type switch to pick out the text ones:

```go
for _, block := range response.Content {
    switch variant := block.AsAny().(type) {
    case anthropic.TextBlock:
        fmt.Println(variant.Text)
    }
}
```

Here `response` is the first value returned by `client.Messages.New`. Inside the `anthropic.TextBlock` case, `variant` has that concrete type, and its `Text` field holds the words you want. Blocks of any other type match no case in this switch and are skipped.